The first-party Claude API lists eighteen models for data residency, the feature that includes the `inference_geo` parameter for choosing where inference runs, while Claude Models on Google Cloud (Anthropic managed) lists seventeen. A single model accounts for that gap, and it is also absent from the fourteen models listed for Claude Platform on AWS. The model is Claude Mythos Preview, whose data residency listing is limited to the Claude API.